Two editors at a travel magazine disagree about how much freedom to give Claude in their files. Hana wants to see every change before it lands, while Oskar wants a long cleanup finished without being interrupted.

The Claude for Google Workspace add-on for Google Docs, Sheets, and Slides, in public beta as of October 6, 2026, has an editing mode for each of them. "Ask before edits" is the default: each change appears as an approval card with a summary, and Claude waits for approval before making the edit. In "Accept all edits" mode, Claude works through the task and applies changes without stopping. Hana can leave the default as it is. Oskar needs "Accept all edits", with the understanding that changes then go into the file with no pause for his approval.